A skill's `assets/` folder, as described by the skill-creator skill in Anthropic's financial-services repository, typically holds templates, images, icons, boilerplate code, fonts and sample documents that get copied or modified. Four illustrative examples are given: `assets/logo.png` for brand assets, `assets/slides.pptx` for PowerPoint templates, `assets/frontend-template/` for HTML/React boilerplate and `assets/font.ttf` for typography. The stated benefit is twofold. Output resources stay separate from documentation, and Claude can use the files without loading them into context.